# Design note: where the MCP Inspector web client keeps credentials

**Two destinations.** Values typed into a server's Server Settings do not all end up in the same place. Headers are written to the catalog, the file that holds the server list, exactly as you entered them. OAuth client secrets and the `env:` values of stdio servers go to the secret store instead. A credential placed in a header is therefore stored in the catalog as typed.

**Visibility at the point of entry.** The Server Settings, Client Settings and Add / Edit / Clone server dialogs each carry a footer naming the secret store in use, so the information is on screen where a secret gets typed. The footer becomes a warning in four situations: secrets are memory-only and will be lost on restart, they sit in an unencrypted file, the file has loose permissions, or the file can't be read.

**Removal.** When a server has stored OAuth credentials, **Clear OAuth** appears in two one-click places. One is a header icon to the right of the disconnect button. The other is a button on the server's card in the list, available whether or not the server is connected. Both request confirmation because the action has three effects: it deletes the stored tokens and client registration, it revokes the grant unless **Revoke tokens on clear** is off, and it ends a live session. A fresh authorization flow runs on the next connect. Inside OAuth Settings, **Clear stored OAuth state** likewise removes the server's tokens and client registration.